`external_key_id`, the customer-managed encryption key argument of `anthropic_beta_workspace` in the Anthropic Terraform provider (public beta), follows extra rules on Claude Platform on AWS. For an AWS KMS key, the value is the key's ARN. The organization's own key must be a single-Region key in the same Region as the workspace. If the key is outside the workspace's AWS account, it can be attached only by updating an active workspace. The platform validates the key against the workspace at attachment, so a key-policy problem is reported as an error on that request.